**I'm scripting a pre-upgrade check. How can it find out what versions of Anthropic's Python package exist on PyPI?**

There are two routes for the `anthropic` package. With pip:

```bash
pip index versions anthropic
```

Or fetch PyPI's JSON metadata:

```bash
curl -s https://pypi.org/pypi/anthropic/json
```

In the JSON response, the published versions are the keys under `releases`. For a 0.x to 1.x upgrade of the SDK, your script should look for a 1.x entry, take the newest one as the target, and stop with a message if no 1.x release is listed. Both routes need network access.